`page` is the query parameter that moves through results of List Effective Spend Limits, the Claude API endpoint at `GET /v1/organizations/spend_limits/effective` for Claude Enterprise organizations only. Its value is an opaque cursor copied from the `next_page` field of the previous response. That field holds either a string or null. In this example, `NEXT_PAGE` holds the copied cursor:

```bash
curl "https://api.anthropic.com/v1/organizations/spend_limits/effective?page=$NEXT_PAGE" \
    -H 'anthropic-version: 2026-10-21' \
    -H "Authorization: Bearer $ANTHROPIC_API_KEY"
```